A Compliance API key for one linked organization does not return account-level activities, the Activity Feed entries that belong to a member's account and have a `null` `organization_id`. In their place, the key returns that organization's copies of sign-ins and sign-outs. A copy has its own `id`, and its `organization_id` is the organization that it was copied to. Activities from before December 2026 have no copies.